StockPilot, the agent in Anthropic's Code with Claude 2026 Workshop W5, comes with a fictional backstory. Participants are told they have inherited it from an outdoor-gear retailer, where it handles inventory and has been in production use for six months. Over that time it accumulated 12 tools, 3 hardcoded subagents and a system prompt of 402 lines. The workshop states its diagnosis this way: "Every piece was a reasonable decision when it was added. The aggregate is the problem."